A parking-garage kiosk assistant sends the `thinking` type `"disabled"` on every request, and a sister product for fleet dispatch sends `"between_tools"`. Both share a configuration file in which someone is about to replace the Claude model ID for conversations already underway.

The ID is not the only thing to review. Before moving a conversation whose requests set `"disabled"` or `"between_tools"`, check which thinking types the new Claude model accepts. A type that the new model doesn't accept causes a 400 error.

This differs from what happens to thinking blocks, the reasoning saved from earlier turns. A block the new model can't use never causes an error; the API drops it for that request. So the developer looks up the accepted types for the destination model, adjusts the `thinking` setting if needed, and continues sending the whole conversation.